**Q: "Not copied to your storage" next to Cases, transcripts. EFS, Claude Platform on AWS. Do I need to escalate?**

You can fix that one yourself. In the Claude Console, open the Data retention page for the workspace, choose your bucket under **Safety Case and Transcript storage**, and click **Save**. Enterprise Frontier Safeguards (EFS), which is in beta, requires a bucket in that setting even when the Claude Console labels it optional.

Know before saving that you can't clear this setting afterward while the workspace stays on EFS. Escalation applies to two other results on the Workspaces page: when **Cases, transcripts** is missing, or when it shows a bucket other than the one you selected. For those, contact your Anthropic account team before sending real traffic.